**What do all the fields on a transparency log key mean, and what if my library can't handle one of the key types?**

Each `log_keys` entry from `GET /v1/compliance/transparency_log/keys` (the Compliance API's Access Transparency transparency log, in beta) has five string fields:

- `verifier_key`: the key as a C2SP note-verifier string, `<origin>+<key_hash>+<base64 key>`.
- `key_hash`: 8 lowercase hex digits that match the key to a checkpoint's signature line.
- `fingerprint`: 64 lowercase hex digits, computed as SHA-256 of the DER `SubjectPublicKeyInfo`.
- `algorithm`: the key type, for example `ecdsa_p256_sha256` or `ml_dsa_65`.
- `public_key`: the DER `SubjectPublicKeyInfo`, base64-encoded.

When an entry's `algorithm` is one your verifier doesn't support, skip that key and continue with the others. Make that check before you try to parse its `verifier_key`.